**"Needs an eval" keeps blocking my Claude API effort change. Do I have to build a whole testing framework?**

A minimal eval is enough, and it is the cheapest way to clear a tradeoff lever such as effort, budgets or model choice. It has three working parts:

- **Inputs:** about 20-30 real requests, pulled from production logs or written by hand, then frozen so every configuration sees the identical set.
- **Judgment:** some way to decide whether each output passes.
- **Runner:** a script that takes one configuration per invocation, records outputs with `response.usage`, and reports pass rate and cost per task.

A sweep needs nothing more than a loop that calls the runner once per configuration. Estimate the API cost and get approval before running.